**When you can read a file in the Code tab but not change it**

A cloud session in Claude Desktop's Code tab lets you look at files without editing them yourself. The same limit applies over SSH to macOS or Windows machines, and to SSH or WSL sessions that use a third-party provider. In such cases, have Claude make the edit. Otherwise, WSL sessions and SSH sessions on Linux allow direct editing of most text files from Claude Desktop v19.28495.1 onward. The editor these rules govern is the file pane.